**Some Claude IDs on Bedrock have a date and a colon in them. Which ones, exactly?**

Four base model IDs on Amazon Bedrock include a date and end in `-v1:0`:

| Model | Base model ID |
| :---- | :---- |
| Claude Haiku 4.5 | `anthropic.claude-haiku-4-5-20251001-v1:0` |
| Claude Opus 4.5 (deprecated) | `anthropic.claude-opus-4-5-20251101-v1:0` |
| Claude Opus 4.1 (deprecated) | `anthropic.claude-opus-4-1-20250805-v1:0` |
| Claude Sonnet 4.5 (deprecated) | `anthropic.claude-sonnet-4-5-20250929-v1:0` |

Claude Haiku 4.5 is the only one of the four that isn't marked deprecated. Keep the date and suffix when you add a routing prefix to form the inference profile ID, as in `us.anthropic.claude-haiku-4-5-20251001-v1:0`. If you call `bedrock-runtime` with cURL, a model ID containing a colon needs cURL 8.9.0 or later, which signs that path correctly.